Reviewing a junior colleague's meeting recorder, Amara notices that the program simply exits and never releases anything it set up. She wants a shutdown order to recommend.

The partner-built Zoom plugin's Windows Meeting SDK reference supplies one as a `CleanSDK()` function. It unsubscribes the video and audio raw data helpers, destroys the authentication and meeting services, and calls `CleanUPSDK()` last. Every pointer is tested before use and set to `nullptr` afterward.

```cpp
void CleanSDK() {
    // Unsubscribe from raw data
    if (videoHelper) {
        videoHelper->unSubscribe();
        videoHelper = nullptr;
    }
    
    if (audioHelper) {
        audioHelper->unSubscribe();
        audioHelper = nullptr;
    }
    
    // Destroy services
    if (authService) {
        DestroyAuthService(authService);
        authService = nullptr;
    }
    
    if (meetingService) {
        DestroyMeetingService(meetingService);
        meetingService = nullptr;
    }
    
    // Clean up SDK
    CleanUPSDK();
}
```

Amara pastes the function into her review and points out the three stages: unsubscribe, destroy the services, clean up the SDK.